With a town council meeting tomorrow and an eighty-page planning report she hasn't opened, Beatrice has been skimming headings and hoping to catch the main points. Uploading the PDF to Claude and asking for a summary fits her problem. The evaluation answers in the Claude Cookbook guide "Retrieval augmented generation" (July 2, 2024) describe this use: a person uploads PDFs and has Claude summarize their content, which makes long documents easier to understand without reading everything.

Beatrice uploads the report and writes something like, "Summarize this planning report." In the guide's recorded run, an answer from Claude 3 Haiku also mentioned question-answering and data extraction with PDFs. The Claude 3.5 Sonnet judge accepted that answer as correct, because the extra detail did not contradict the core use of uploading and summarizing.